**Q: Timing model latency in an eval with retries and a semaphore. Where does the clock start?**

It starts when the final, successful request is sent, according to the audit checklist in Anthropic's eval-audit-and-sweep skill. Time-to-first-token (TTFT) runs from that send to the arrival of its first token, and time-to-last-token (TTLT) runs from the same send to the arrival of its last token. Both leave out four things: client-side retry loops and their backoff sleeps, waiting in a local queue or semaphore before sending, connection setup that a real deployment would amortise away, and post-processing after the stream closes. The checklist's example is a request retried three times with exponential backoff: the thirty seconds of sleeping is recorded as wall-clock overhead and kept out of the model-latency column.